Setting `served_version_id` on an organization-owned plugin in the Claude Enterprise Plugins API handles a rare case: an upload to an unpinned plugin that was stored without being served. This can happen while a version saved in claude.ai waits for its content scan. Pointing the field at the uploaded version serves it, but it also pins the plugin, so later uploads are no longer served automatically. In the Anthropic Python SDK:

```python
client = anthropic.Anthropic()

plugin = client.organization.plugins.update(
    "plugin_01Hq3vX8kZcN2mB7pR4tY9wL",
    served_version_id="pluginver_01Jd5sK2nQ8wE4rT6yU1iO3p",
)
```